**Q: An org we want to bring under our Claude SSO is already attached to a different parent organization. Can it be moved, and is there any catch?**

It can be detached, and the way to do that is to contact support. An organization can't be invited to merge while it belongs to another parent organization, the entity that stores shared single sign-on (SSO) settings for Claude and Claude Console organizations. The catch is significant: detaching wipes that organization's existing domain verification and its SSO/SCIM configuration, SCIM being one of the user provisioning methods. Confirm that the organization's admins know about this before you send the request to support.